The Code tab in the Claude mobile app is how Claude Code is used from a phone: download the Claude app for iOS or Android and tap that tab. A second option is the iMessage plugin, which lets you send tasks to Claude Code from any Apple device. It ships in the official `claude-plugins-official` marketplace and installs with this command:

```
/plugin install imessage@claude-plugins-official
```